**Finding rate limit information and the status code of a Ruby stream**

Rate limit information, request IDs and similar metadata travel in the HTTP response headers of a streaming request. When you stream with the Anthropic Ruby SDK, the `MessageStream` from `client.messages.stream` makes them available through its `headers` method. To learn which HTTP status code the streaming request received, call the companion method `status`.

```ruby
# stream is a MessageStream
response_headers = stream.headers
http_code = stream.status
```